**A thesis helper that edits LaTeX and plots data**

Graduate students use a writing assistant that modifies their LaTeX files and runs scripts to redraw figures. It dates from Claude Sonnet 4, with an earlier version of the text editor tool, a handler that reverts the last change, and code execution. The maintainer is moving it to Claude Sonnet 5.6.

Claude Sonnet 5.6 accepts just one version of the text editor tool, `text_editor_20250728`. For the file editing, the maintainer should:

- switch the tool version to `text_editor_20250728`,
- name the tool `str_replace_based_edit_tool`,
- delete the code that handles the `undo_edit` command.

Because the assistant also uses code execution for its figures, that tool should be upgraded to `code_execution_20260521`. The steps for Claude Sonnet 4 also cover earlier Sonnet models, such as Claude Sonnet 3.7.